**Who owns the connectors and credentials we set up for Claude Tag: the Slack workspace or our Claude organization?**

Your organization does. Much of what Claude Tag stores on Anthropic's side is tied to places in Slack. A scope, for instance, belongs to a workspace or a channel and carries custom instructions, a version setting, and the bundles and access applied there.

The bundles themselves are different. Bundles, connectors, and credentials set up for Claude Tag belong to the organization, not to any one Slack workspace. A scope records which bundles and access apply in that workspace or channel, but applying a bundle there doesn't make the workspace its owner.